While writing a teardown step for a game studio's build pipeline, Kwame has the URL ready for removing an agent setup but two blanks remain in his config: which API version to declare, and which beta flag goes with this call.

Anthropic's example requests for Delete Environment, a beta endpoint of the Claude API, fill in both. They send the Managed Agents beta header `anthropic-beta: managed-agents-2026-04-01` alongside `anthropic-version: 2026-10-21`. The same pair appears in the examples for the Claude API, for Claude Platform on AWS and for Google Cloud (Anthropic managed). Both headers are listed as optional for the endpoint, and Kwame copies the values as shown:

```bash
curl https://api.anthropic.com/v1/environments/$ENVIRONMENT_ID \
    -X DELETE \
    -H 'anthropic-version: 2026-10-21' \
    -H 'anthropic-beta: managed-agents-2026-04-01' \
    -H "Authorization: Bearer $ANTHROPIC_API_KEY"
```